**Why does a nearly blank, high-resolution scan cost so many tokens? I assumed I was paying for how much content is on the page.**

You are paying for pixels. The Claude API tokenizes images and PDFs by pixel area, at roughly one token per 28×28 patch. Cost therefore scales with resolution and not with information content, so a mostly empty image uses about as many tokens as a detailed one with the same dimensions.

In the Claude Cookbook's cost optimization guide of August 9, 2026, a request with a 2048×1536 photo counted 4,088 tokens, and the same photo at 960×720 counted 928. Lowering the resolution to what the task needs is what reduces the bill.